**How to Write Section 5.3, Lifestyle Considerations, of a Phase 2 or 3 Protocol**

These steps follow the NIH-FDA template for Phase 2 and 3 clinical trial protocols, which ships with the clinical-trial-protocol skill in Anthropic's anthropics/healthcare repository.

1. **Decide whether 5.3 applies.** If the trial has no lifestyle content, keep the heading and note it as not applicable.

2. **Describe each restriction.** Cover lifestyle and diet limits during any part of the study. The template's examples are food and drink restrictions, timing of meals relative to dosing, intake of caffeine, alcohol or tobacco, and limits on activity. Add considerations for household contacts.

3. **State the response to prohibited care.** Say what action will be taken if a prohibited medication, treatment or procedure is indicated for a participant's care. Early withdrawal is the example that the template gives.

4. **Adapt the food and drink example.** The sample wording, offered as a guide to customize, asks participants to refrain from red wine, Seville oranges, grapefruit or grapefruit juice. A bracketed option extends this to pomelos, exotic citrus fruits, grapefruit hybrids or fruit juices. The restriction runs from [X days] before the start of the study intervention until after the final dose, so the writer supplies the number of days.

5. **Set the caffeine and alcohol windows.** The sample text has participants abstain from caffeine- or xanthine-containing products, such as coffee, tea, cola drinks and chocolate, for [x hours] before the start of each dosing session. For alcohol it gives 24 hours. Both continue until after collection of the final pharmacokinetic (PK) and/or pharmacodynamic sample.

Example text that does not suit the trial should be modified or deleted, and the template's instructional text is removed from the finished protocol.